**Can this model pick up a turn where it paused?**

Before building pause-and-resume logic on the Claude API, check the model ID in your request. A Haiku workload qualifies on `claude-haiku-5-5`. Sonnet qualifies on `claude-sonnet-5`, `claude-sonnet-5-5` and `claude-sonnet-5-6`. Opus is covered by `claude-opus-4-8`, `claude-opus-5`, `claude-opus-5-5` and `claude-opus-5-6`. The remaining six are `claude-fable-5`, `claude-fable-5-1`, `claude-fable-5-2`, `claude-mythos-5`, `claude-mythos-5-1` and `claude-mythos-5-2`. Together these make up the supported models for Resumable Messages, the beta feature that uses the `resumption-2026-10-08` header.